One request for per-user cost in a Claude Enterprise organization can span no more than 31 days. Without an explicit end, the window closes at the current time or 31 days after `starting_at`, whichever comes first. The end itself is excluded from the range, and either boundary written in a minute's final second (23:59:59, for example) is treated as the following minute's start. On the legacy `GET /v1/organizations/analytics/user_cost_report` endpoint, the end is set with `ending_at`, which is optional unless `bucket_width` is used.